The **Request higher limits** form in the Claude Console is unavailable to some organizations on Claude Models on Google Cloud (Anthropic managed). Any one of three conditions blocks it: HIPAA readiness is enabled, a zero data retention (ZDR) arrangement is in place, or customer-managed encryption keys (CMEK) are turned on. In those cases the **Rate limits** page displays **Contact sales**, or sending the form produces an error. The organization should ask its Anthropic account representative or sales. Organizations without these conditions can take that route too.